**I assume the stock screening in the Market Researcher plugin only finds things to buy, using numeric filters. Have I got that right?**

Not quite, on either count. The idea-generation component of the Market Researcher plugin in the Claude marketplace is meant to surface both new long ideas and new short ideas. A long idea is a bet that a stock will rise, and a short idea is a bet that it will fall. Numeric filters are also only one of its methods: the listing says it combines quantitative screens, thematic research and pattern recognition. Its overall job is described as "Systematic stock screening and investment idea sourcing."